**Writing a backfill job against the Usage and Cost Analytics API, including three days of per-minute data around an outage. What range rules should the loop respect?**

There are four. A request spans at most 31 days, and with `time_bucket_width=1m` at most 24 hours, so your three per-minute days take three requests. `starting_at` must fall on or after January 1, 2026. It must also be within the last 456 days, and both conditions apply together. Finally, `ending_at` is required whenever `time_bucket_width` is set.

This is stricter than the legacy Usage and Cost API, which took any date range and paged forward bucket by bucket. With the Analytics API, which is in beta, your code splits longer periods into several requests. Because `starting_at` is inclusive and `ending_at` is exclusive, one chunk's end can serve as the next chunk's start.